The instruction "Pull the latest actuals into the driver model" is the opening of Claude Academy's forecast scenarios prompt. It tells Claude to rebase the forecast on the period that just closed. Because of that step, the base, upside and downside scenarios all begin from the same true-up to actual results, and the planning cycle isn't held up waiting for someone to roll the model forward by hand.